**`workflows: {"type": "disabled"}`**

This setting switches off dynamic workflows, the background runs of many agents, for a Claude Managed Agents (beta) agent. It must be written out, because the `multiagent_20261001` type has workflows on by default. Use it when workflows are unwanted, for example to hold down the agent's cost. A Python block for an agent that delegates to copies of itself without workflows:

```python
multiagent={
    "type": "multiagent_20261001",
    "subagents": {"type": "enabled", "predefined_agents": [{"type": "self"}]},
    "workflows": {"type": "disabled"},
}
```